The C#, Java, PHP and Ruby SDKs from Anthropic each include the tool runner, a beta helper that runs a developer's tools when Claude calls them and handles the agentic loop. These four are absent from a shorter group: the SDKs named as having a session tool runner, which runs tools for a Managed Agents session's custom tool calls. That group is Python, TypeScript and Go. Finding a tool runner in an SDK therefore does not show that it has the Managed Agents version.